`Anthropic.Aws` (C#) and the `aws` feature of the `anthropic` crate (Rust) are the install targets for Claude Platform on AWS, the service Anthropic operates through AWS infrastructure.

In C#, run `dotnet add package Anthropic.Aws` and construct:

```csharp
new AnthropicAwsClient()
```

In Rust, run `cargo add anthropic --features aws` and construct:

```rust
anthropic::platforms::aws::Client::from_env()?
```

Either client needs an AWS region (`AWS_REGION`) and a workspace ID (`ANTHROPIC_AWS_WORKSPACE_ID`); there is no default fallback for these values.